`messages.create`, `Messages.Create` and `Messages.New` are three spellings of one operation in the Anthropic SDKs: sending a request to the Claude Messages API. Each is called on `client`, the SDK client object.

| SDK | Call |
|---|---|
| Python | `client.messages.create(...)` |
| TypeScript | `await client.messages.create({...})` |
| C# | `await client.Messages.Create(new MessageCreateParams {...})` |
| Go | `client.Messages.New(context.Background(), anthropic.MessageNewParams{...})` |

Python passes keyword arguments and TypeScript passes an object literal. C# and Go each pass a typed parameter value, and Go puts a context ahead of it.